A biotech lab's platform engineer copies a channel template from an old project and uses it to bring Claude into a new Slack channel for assay results. The call returns `404`, and she starts rechecking the channel and workspace IDs, which all look right.

The code in `error.details.error_code` points elsewhere. In the Claude Tag API (beta, Claude Enterprise organizations only), `slack_channel_set_up_environment_not_found` arrives with status `404` and this message:

```text
settings.environment_id: names no environment the organization can use
```

The missing thing is the environment named in the settings. The channel itself was set up and stays that way, with nothing stored. She should correct `settings.environment_id` so that it names an environment her organization can use. After that, she can either change the channel's settings or repeat the setup request.